A team that wants to run the Managed Agents API on its own server starts by contacting its Anthropic account team, which handles access requests for this option. If one of your Claude Console organizations was granted access earlier, signing in to the Console and switching to that organization is the step to take. The offering to name in the request is self-hosted Claude Managed Agents.